**Including the previous prompt and response in Claude**

Giving Claude the previous prompt and response is a technique that Anthropic recommends after a reply that was too brief or only partially complete. The next prompt carries two items along with the new request: the earlier prompt and the response that Claude gave to it. Supplying both is meant to let Claude pick up where it left off.